Kwame, a senior developer porting a media player, knows that his translation rules can't foresee every oddity in the old code. He asks what a translating agent should do when it meets a case that nobody wrote a rule for.

The Claude Code Migration Kit's Step 3 prompt, `prompts/04-translation-kickoff.md`, sets out the job. Every agent reads the rulebook, the `RULEBOOK.md` file of migration rules. Each implementer agent then translates its one file. Anything the rulebook doesn't decide gets a greppable marker, meaning a fixed string that a text search will find, such as:

```
TODO(port)
```

The prompt shows this as the placeholder `[TODO(port)]`, to be replaced with the project's own TODO/PERF/BUG markers per rulebook §3. The implementer also puts a status trailer at the bottom of the file. Kwame can later search the translated tree for his markers to see the undecided cases.